**How to check a lesson package for agreement**

The output contract of the `k12-lesson-plan-creation` skill, from Anthropic's anthropics/k12-teacher-skills repository, holds that a teacher trusts a package because every part agrees with every other part. These checks follow its rules.

1. **Match materials to phases.** Every item in the materials list must be used by a named phase of the lesson. A counted set must match its enumeration, so "Picture cards, 18" lists 18 words. Anything a student page has students use must be named in the plan's Materials and in the phase that uses it.
2. **Confirm each item is classroom-ready.** An item qualifies if it is a page the package ships, equipment the classroom has, or a sourced resource with its access path stated: exact title and source, plus a link when one could be confirmed. Anything harder to get stays out unless the teacher steered toward it.
3. **Compare repeated text.** A problem, source, vocabulary term, look-for or set of numbers that appears in several documents is worded once and reused identically. Student pages carry exactly the tasks the plan describes, with the same count, numbers, contexts, reading level and cognitive load.
4. **Read the exit ticket three times.** It must be word for word the same on the student page, in the plan and on the observation template.
5. **Test the sort buckets.** These are the categories for sorting exit-ticket responses, and each example response must fit exactly one.
6. **Inspect scripts and answer spaces.** Scripts and worked examples are final say-aloud text. Answer rows match the count requested, and every space sits under a prompt naming what goes in it.